Running and monitoring PostHog experiments from within Claude is an area with four listed tools. Three have "get" in their names, namely `experiment-results-get`, `experiment-get-all` and `experiment-get`, and the fourth is `experiment-create`. They are part of the tool list that the Claude marketplace gives for the PostHog connector.